**`SDKControlReloadPluginsResponse` (TypeScript Agent SDK)**

`SDKControlReloadPluginsResponse` is what `reloadPlugins()` returns in the TypeScript Agent SDK, and its collection fields describe the session after the call. `commands`, `agents` and `mcpServers` hold the session's commands, subagents and MCP server status, in the same shapes that `supportedCommands()`, `supportedAgents()` and `mcpServerStatus()` return. `plugins` lists the loaded plugins, and `error_count` is the number of errors from loading plugins.

```typescript
// q is the Query object that query() returned
const result = await q.reloadPlugins();
console.log(result.error_count);
```